**Q: Claude says it's "organizing its thoughts." Bug?**

No, that message is expected. It occasionally appears during long conversations and tells you that automatic context management is working. Your chat has approached the limit of the context window, which is Claude's working memory for a single conversation, and Claude is summarizing earlier messages so the exchange can continue. The full chat history stays preserved, and Claude can still refer to it afterward.

Automatic context management runs only when code execution is enabled. Conversations long enough to trigger it also consume more of your usage limit, so consider a new chat if you're close to that limit.